A backend developer has used Claude Code for a few weeks on a large service and suspects that she is doing by hand things that could run automatically. She doesn't know which add-ons would suit her particular repository, and she would rather not try them one by one.

Claude Code Setup is a plugin made for that question, listed in the Claude marketplace on claude.com. It analyzes a codebase and recommends tailored Claude Code automations. Its advice comes from examining the project itself, namely its structure, its dependencies and its patterns, and from those it suggests the most valuable integrations. With the plugin installed, she can type "recommend automations for this project", and it will analyze her service and return recommendations fitted to that code.